Before writing interruption logic for her own project, Amara, a backend engineer, wants to watch a working example of a long task being stopped under the 2026-07-28 MCP revision.

The MCP Inspector repository ships composable test servers, and one config demonstrates this. She clones and builds them, then starts the server from the repo root:

```bash
git clone https://github.com/modelcontextprotocol/inspector
cd inspector && npm install && npm run build
cd clients/web && npm run test-servers:build && cd ../..
node test-servers/build/server-composable.js --config test-servers/configs/cancellation-modern-http.json
```

The server prints its URL on stderr. Since the Inspector's protocol era defaults to `legacy`, she picks `modern` in **Server Settings** and connects. She runs the `slow_task` tool and clicks **Cancel** after a few seconds. On this modern Streamable HTTP connection the Inspector closes the request's SSE response stream, and the server's terminal prints how far the task got before it stopped.